Priyanka leads a backend team whose pull request workflow sorts Claude's inline comments before they appear. She is about to switch the workflow from a stored API key to short-lived tokens and wants to know whether that sorting will keep working.

The feature she relies on is inline comment classification in Claude Code Action, known as `classify_inline_comments`. It currently requires `anthropic_api_key`. With Workload Identity Federation, where the workflow's GitHub OIDC token is exchanged for a short-lived Anthropic access token, classification is skipped and unconfirmed inline comments are posted directly.

Adding the key back beside the federation inputs does not give her both, because a static credential takes precedence and federation will not be used. For now Priyanka chooses between keeping `anthropic_api_key` with classification and using federation with unconfirmed inline comments going straight onto the pull request.